During code review at an architecture firm, someone spots `aws-external-anthropic:*File` in the policy for a blueprint-upload worker on Claude Platform on AWS. The author meant it as shorthand for everything to do with uploaded files, and the worker's failure to list its uploads had gone unexplained.

The pattern is wrong in both directions. It matches `CreateFile`, `GetFile`, and `DeleteFile` but skips `ListFiles`, whose name ends in "files". IAM action matching is also case-insensitive, and "Profile" ends in "file", so the wildcard picks up `CreateUserProfile`, `GetUserProfile`, `UpdateUserProfile`, and `DeleteUserProfile` as well.

To target only the Files API, whether granting or denying, the policy names the four actions:

```text
aws-external-anthropic:CreateFile
aws-external-anthropic:GetFile
aws-external-anthropic:ListFiles
aws-external-anthropic:DeleteFile
```